# Self-Check Quiz: Starting and Leaving a Managed Agents Loop (Rust)

Four questions on the event loop of a Claude Managed Agents session, written with the beta methods of the Rust SDK. In each, `events` is `client.beta().sessions().events()`.

**1.** A program sends `BetaManagedAgentsEventParams::user_message("Rename the config keys")` and afterwards calls `events.stream(&session.id).await?`. What can go wrong?

**2.** The stream yields `SessionStatusIdle(idle)`, and `idle.stop_reason.kind()` returns `"requires_action"`. Should the loop break?

**3.** A `SessionError` event arrives. Which is right: break, or log and read on?

**4.** An `AgentCustomToolUse` event, which asks the client to execute one of its own tools, has an `evaluated_permission` of `None`. The handler returns `Err(anthropic::Error::other(problem))`. Did the tool run, and is the session closed?

## Answers

**1.** Events can be missed. The stream delivers nothing from before its opening, so the sequence is `let mut stream = events.stream(&session.id).await?;`, then the message, then a loop over `stream.try_next().await?`.

**2.** No. That stop reason must not end the loop. The turn is finished on an idle event with any other stop reason, or on `SessionStatusTerminated(_)`.

**3.** Log and read on, for example with `eprintln!("Session error: {:?}", event.error)`. Should the session give up, an idle or terminated event comes afterwards, and the rule from answer 2 decides the exit.

**4.** The tool did not run, which is the purpose of a catch-all arm in the match on `&call.evaluated_permission`: it covers `None` and any value that the client doesn't recognize. The return stops only the client's loop, and the session remains open.